**Q: Our feature planning lives on a Miro board, but I want it as files on my machine before I start building in Claude Code. What does that?**

The `/miro-code-spec` skill does. It is one of the custom skills in the Miro plugin for Claude Code, the plugin that connects Claude Code to Miro boards, and it is meant for development workflows. The skill extracts the content of a Miro board into local spec files, meaning specification files, for use in planning and implementation. After connecting your Miro workspace, you can share the board URL and ask in natural language. The plugin's marketplace listing gives "Extract specs from the board" as an example prompt.